A game developer on Windows keeps a large art folder outside her repository and points to it from inside a project copy with an NTFS junction, a link to another folder. She has a leftover Claude Code copy of the project to delete, and her Git install is old.

She should update Git before cleaning up. The copy is a git worktree, a separate working directory with its own branch, and the command to remove it is:

```bash
git worktree remove <path>
```

On Windows, running this on a Claude Code worktree that contains an NTFS junction calls for Git for Windows 2.54 or later. Older versions can also delete the files in the folder that the junction points to, which in her case means the art assets themselves. She installs 2.54 or newer first, then removes the worktree.